**How to add version, entrypoint and repository attributes to Claude Code telemetry**

A default Claude Code OpenTelemetry export leaves out three kinds of attribute: `app.version`, `app.entrypoint` and the repository identity. Each has its own switch, and each switch defaults to false.

1. Enable telemetry and set the three variables before starting Claude Code.

```bash
export CLAUDE_CODE_ENABLE_TELEMETRY=1
export OTEL_METRICS_EXPORTER=otlp
export OTEL_LOGS_EXPORTER=otlp
export OTEL_EXPORTER_OTLP_PROTOCOL=grpc
export OTEL_EXPORTER_OTLP_ENDPOINT=http://localhost:4317

export OTEL_METRICS_INCLUDE_VERSION=true
export OTEL_METRICS_INCLUDE_ENTRYPOINT=true
export OTEL_METRICS_INCLUDE_REPOSITORY=true
claude
```

2. Confirm that Claude Code is v2.1.269 or later if you want repository data. That switch adds `vcs.repository.url.full`, `vcs.owner.name`, `vcs.repository.name` and `vcs.provider.name`, derived from the repository's `origin` remote.

3. Read `app.entrypoint` to learn how each session was launched. Its values include `cli`, `sdk-cli`, `sdk-ts`, `sdk-py` and `claude-vscode`. Claude Desktop Code tab sessions outside the cloud report `claude-desktop`, or `claude-desktop-3p` on a third-party deployment. Claude Tag sessions report `claude-in-slack`. Cloud values include `remote`, along with `remote_desktop` and `remote_mobile` for sessions begun from Claude Desktop or the mobile app.

4. Leave the switches that already default to true alone unless you want less data. `OTEL_METRICS_INCLUDE_SESSION_ID` covers `session.id`, which is Claude Code's own session ID and is replaced when someone runs `/clear`. It also covers `ccr.session.id`, the value of `CLAUDE_CODE_REMOTE_SESSION_ID` on sessions running in a cloud environment. `OTEL_METRICS_INCLUDE_RESOURCE_ATTRIBUTES` covers the custom keys you define in `OTEL_RESOURCE_ATTRIBUTES`, for example `department` or `team.id`, so those appear on metrics and events without another step.